**Latest message or upload: the moment that sets the app label in Inference hooks**

The app that uploaded a file is the one reported when an AI security server receives a file frame from Claude Enterprise Inference hooks. For the other two events, prompt and tool call frames, the reported app is normally whichever one sent the user's most recent message. The device in the user's hand may not match: someone controlling a computer session from a phone can appear with the computer's value, `"cli"` for instance. All of this is expressed through `source.client`.